**How do I reconcile user profile restrictions and bans without relying on a webhook arriving?**

Query the profiles themselves. User profile events in the Claude API's organization webhooks beta describe enforcement actions, where Anthropic restricts or bans one of your user profiles, or that restriction or ban ends. The catch-up method is to list your user profiles by enforcement status. If a profile appears in none of those lists, it has no open action.

Note that delivery of the two event types, `user_profile.enforcement_action_opened` and `user_profile.enforcement_action_resolved`, isn't live. You can register an endpoint for them, but Anthropic doesn't send them. As with any catch-up run, first confirm that the endpoint's `state` is `enabled`.